Marisol runs a small pottery studio and has a booking site that works on her laptop but isn't online yet. The "Reserve" button sometimes does nothing, and she wants help seeing what happens in the browser when it is clicked.

Anthropic's anthropics/skills repository on GitHub includes a skill for this kind of problem, at `skills/webapp-testing/SKILL.md`. A skill is a folder of instructions, scripts and resources that Claude loads dynamically for a specialized task. The webapp-testing skill describes itself as a toolkit for interacting with and testing local web applications using Playwright.

It lists four supported uses: verifying frontend functionality, debugging UI behavior, capturing browser screenshots and viewing browser logs. Marisol's site is a local web application, and her unresponsive button is UI behavior to debug, with screenshots and browser logs available as evidence.